**Why a Claude Console key fails with the Claude Tag API**

A key generated in the Claude Console won't work for calls to the Claude Tag API (beta, limited to Claude Enterprise organizations). To get one that does, a developer asks the organization's primary owner to open claude.ai, go to **Organization settings > API** (https://claude.ai/admin-settings/api-access), and create the key on that API settings page. The kind of key required is an Enterprise Admin API key.